**The 30-second output drain in `claude -p`**

The drain wait is a pause that Claude Code's non-interactive mode, `claude -p`, can take before it exits. It concerns streamed output, such as the JSON events produced by `--output-format stream-json`. When the program on the receiving end reads that stream slowly, output queues up, and Claude Code gives the queue as long as 30 seconds to drain before the process exits.